Extra fields in a small business owner's tracking sheet go stale and turn the sheet into something that feels like homework. That is the reason Anthropic's Small Business plugin gives for holding the structure to four tabs and instructing Claude to resist additions. The four are Contacts, Deals, Activity and Queue, and together they make up the lightweight CRM that the crm-autopilot skill sets up for owners with no CRM.